An analyst at an investment firm is studying AI developer tools and needs to know which model sits underneath one code review product, and why its makers picked it.

For Greptile, the answer at the time of Anthropic's case study was Opus 4.5. Co-founder and CEO Daksh Gupta gave the company's reason: "We believe it to be the best coding model for everything we're trying to achieve with detecting bugs and anti-patterns in code." That assessment is Greptile's belief, tied to its own goal. Gupta named two further benefits: "The prompt caching works well for our use case, and the integration with MCP has been valuable." Prompt caching reuses previously processed prompt content, and MCP is the Model Context Protocol. Greptile builds its review agent on the Claude Agent SDK.